Nothing about a courier firm's bucket seems to touch the existing setup at a route-briefing assistant, so its developer schedules the change for a quiet afternoon without telling anyone. The vendor already has a storage bucket of its own receiving data.

One conversation is missing from the plan. While Enterprise Frontier Safeguards (EFS) on Claude Platform is in beta, a platform should talk to its Anthropic account team before it attaches a customer's bucket or registers a customer's key. The attach can affect whether Transcripts and Safety Cases arrive in the organization's buckets, and that includes the vendor's own bucket, not only the courier firm's.

The developer contacts the account team first, then reschedules the attach. The same step comes first if the courier firm later asks to have its own key registered during the beta.